"I got rid of it, but it's still there," says a paralegal. A coworker had shared a set of Claude instructions for summarizing meeting notes, and after the paralegal selected **Remove**, the entry remained in her list.

Nothing went wrong. The shared item is a skill, a directory with a `SKILL.md` file of instructions that Claude loads for matching tasks. In claude.ai and the Claude desktop app, removing a skill that someone shared directly with you turns it off. It stays in your list so that you can turn it on again.

If she wants it back, she selects **Turn on** or **Enable** on the skill's row or in its three-dot menu, whichever her list shows. Shared skills aren't reviewed by Anthropic, so she should read the `SKILL.md` and the other files before using it.